Mira maintains a TypeScript agent that watches a staging deployment. Over a long session it has set up several timed prompts, and she has been tracking them in a spreadsheet because she can't remember which ones exist. She wants the agent itself to report what is scheduled.

The `CronList` tool, whose input type is defined in the TypeScript Agent SDK (`@anthropic-ai/claude-agent-sdk`), does this. It needs no arguments at all:

```typescript
type CronListInput = {};
```

A call lists the scheduled cron jobs, which are prompts set to run on a cron schedule. The listing covers two kinds. Durable jobs come from `.claude/scheduled_tasks.json`, the file that lets a job survive restarts. Session-only jobs come from the current session. Mira can drop the spreadsheet and ask the agent for its scheduled jobs, and one `CronList` call shows both kinds together.